Workload Identity Federation lets a product's back end authenticate its requests to `auth.claude.com` with a token from the developer's identity provider. Any OpenID Connect issuer works as that provider. This applies to Linked billing in Claude Platform OAuth, a beta service, where the back end calls `auth.claude.com` to exchange a one-time code for a connection ID and OAuth tokens.